No change is made until the user approves it, according to the claude.com marketplace listing for a Claude plugin that handles Google Tag Manager web and server containers. The work the listing describes runs from reviewing containers, through creating and updating tags, triggers and variables, to previewing workspaces and publishing versions. The listing credits these actions to Markifact's Google Tag Manager MCP, which is used by the plugin called Google Tag Manager by Markifact.